**Boiled down, how does Anthropic think humans and AI will split the work of building software?**

According to Anthropic's 2026 Agentic Coding Trends Report, the patterns emerging in 2026 suggest a division along these lines: human expertise concentrates on defining which problems are worth solving, and AI handles the tactical work of implementation. Anthropic describes this as the direction software development is evolving toward, a trend the patterns suggest rather than a finished state. It matches the report's forecast that engineers will increasingly orchestrate long-running systems of agents while focusing on architecture and strategy.